The pre-release check at a wedding-planning app submits a bulk job of venue blurbs to Claude and turns green as soon as the submission is accepted. The developer takes that as proof that the prompt builder produces well-formed requests.

With the Message Batches API, acceptance proves less than that. Each request in a batch carries a `params` object with the standard Messages API parameters, and the API validates that object asynchronously. Validation errors come back only when processing of the entire batch has ended. Most batches complete within 1 hour, and results are accessible when all messages have completed or after 24 hours, whichever comes first, so a malformed request can stay unnoticed for a long while.

A better check takes one request from the prompt builder and sends the same shape to the Messages API first. That verifies the input is built correctly before the full list of venues is submitted.